**Timeline: how the unified Claude reached each plan**

Claude Cowork was the separate space Anthropic had built for bigger pieces of work, while chat was the ordinary conversation with Claude. In 2026 Anthropic combined them, and the combined experience reached different subscription plans at different times.

**September 16, 2026: the announcement.** Anthropic said that Claude Cowork and chat were merging into one Claude. A user could bring a quick question or hand over something larger, such as a report due at noon, in the same place. Claude would take it from there and keep working even after the user had closed their laptop.

**The weeks after September 16: the first plans.** Pro, Max, and Ultra came first. The rollout covered the Claude app on web, desktop, and mobile, and it applied to both existing and new users on those three plans. It was spread over several weeks, and users had nothing to turn on.

**Commitments made on announcement day.** Anthropic said that Team and Free plans would follow soon. It also told Enterprise admins that they would hear from the company at least 30 days before anything changed for their organizations.

**October 23: Enterprise.** An update added to Anthropic's announcement reported that the unified experience was generally available for Claude Enterprise.

**November 12: Team.** A second update reported general availability for Claude Team.

The order was therefore Pro, Max, and Ultra first, then Enterprise, then Team.